**Questions and answers on the changelog entry "Theme Claude Code on desktop"**

*What did the entry announce?*
Anthropic announced in its Claude changelog that Claude Code can be themed in the Claude desktop app using mods, which are customizations for Claude Code. The summary names two things a user can set: the Code tab's colors and a backdrop that sits behind the conversation.

*Were mods introduced with this update?*
No. The entry says, "Mods could already change what Claude Code does, and now they can change how the Code tab looks too." Control over appearance is the part that was added.

*How does someone begin?*
A user asks Claude, in a local Code tab session, to make a mod. The sample that Anthropic offers is a theme that is cream in light mode and dark brown in dark mode.

*Is there a version requirement?*
There is one for colors. Changing them needs Claude Code 2.1.324 or later.

*Where does the changelog file this entry?*
It carries three labels. The feature is Plugins, the surface is Desktop, and the department is Engineering. The Desktop label matches the stated availability, which is the Code tab of the Claude desktop app.